Delete External Key, the Claude API endpoint for deleting an external key config, answers a successful request with HTTP 200 and a small JSON object. An example body looks like this:

```json
{
  "id": "ekey_01AbCdEfGhIjKlMnOpQrStUv",
  "external_key_id": "ekey_01AbCdEfGhIjKlMnOpQrStUv",
  "type": "external_key_deleted"
}
```

The example's External Key ID starts with `ekey_`. It appears in `external_key_id` and again in `id`, which is deprecated.